**What happens in the Cookbook's tool evaluation code if the agent writes two response tags, or forgets one entirely?**

The last match wins, and a missing tag yields `None`. In the Claude Cookbook "Tool evaluation" notebook (Python, September 10, 2025), the agent is asked to wrap its output in `<response>`, `<summary>` and `<feedback>` tags, and `evaluate_single_task` pulls out all three with one helper:

```python
def _extract_xml_content(text, tag):
    pattern = rf"<{tag}>(.*?)</{tag}>"
    matches = re.findall(pattern, text, re.DOTALL)
    return matches[-1].strip() if matches else None
```

The `re.DOTALL` flag lets the tagged content run across several lines. `matches[-1]` selects the final occurrence of the tag, and `.strip()` removes the whitespace around it.